**Briefing: the three heaviest ranking factors in discover-brand**

When the discover-brand skill in Tribe AI's Brand Voice plugin for Claude Cowork ranks the brand materials it has found, it applies five factors in order of priority. The top three are recency, weighted at 30%, explicitness at 25% and authority at 20%. Together they make up 75% of the weighting.

*Recency (30%).* The reasoning is that more recent sources are more likely to reflect the current brand voice. A source updated within the last 6 months scores 1.0. An update within the last year earns 0.7, one within the last 2 years earns 0.4, and anything older than 2 years receives 0.1.

*Explicitness (25%).* A document that explicitly defines brand voice outranks one that merely demonstrates it. The scale has four steps:

- 1.0 for explicit brand instructions, such as "Our voice is..."
- 0.7 for documented tone guidelines, such as "Emails should be..."
- 0.4 for implicit patterns in templates or examples
- 0.2 for voice inferred from conversational patterns

*Authority (20%).* Higher organizational authority is taken to indicate a more trustworthy brand definition. Work authored by the official brand team or the C-suite scores 1.0, and marketing leadership scores 0.7. Team leads or senior ICs (individual contributors) score 0.4, while an individual contributor or an unknown author gets 0.2.

Each of these factors tops out at 1.0, but their floors differ: the lowest recency score is 0.1, whereas explicitness and authority bottom out at 0.2.